**Reviewing a pull request that assigns our Cloud Storage bucket to a workspace. Which fields should I expect in the body?**

For Enterprise Frontier Safeguards (EFS, in beta), the Admin API request to `POST /v1/organizations/workspaces/{workspace_id}` carries up to three fields under `inference_data_privacy`:

- `safeguards_storage`: type `external`, plus `external_storage_id`, the ID of Anthropic's record of your bucket. This directs the workspace's Sealed Safety Data.
- `human_review`: type `disabled`, since attaching alone leaves Anthropic Human Review as it was.
- `transcripts_storage`: optional, type `external` with the same `id`, sent in the same request. Include it if Transcripts and Safety Cases should go to the bucket too.

Also look at what the code does next. The attach doesn't take effect right away, so the rollout should confirm that objects arrive before it sends traffic that must be stored in the bucket.